When a calculation should be run as real Python and the developer doesn't want to operate a sandbox, Claude Platform provides one on Anthropic's infrastructure. A single `client.messages.create` call in the Anthropic Python SDK returns three things: the code Claude wrote, the sandbox's stdout, and a closing answer in text. The feature is the code execution server tool, switched on through the `tools` argument:

```python
import anthropic

client = anthropic.Anthropic()

response = client.messages.create(
    model="claude-opus-5",
    max_tokens=1024,
    tools=[{"type": "code_execution_20260120", "name": "code_execution"}],
    messages=[{"role": "user", "content": "Calculate the standard deviation of [2, 4, 6, 8]"}],
)
```